After signing in with `gcloud auth application-default login`, how can you tell that the credentials are ready for Claude Models on Google Cloud (Anthropic managed)? Ask the gcloud CLI to produce a token from Application Default Credentials, Google's mechanism that the SDK client relies on for its access token. The check is one line:

```bash
gcloud auth application-default print-access-token
```